**`user.tool_confirmation` with `deny` after an interrupt**

`user.tool_confirmation` with the result `deny` cancels a call that asks for confirmation in Claude Managed Agents (beta). It matters after `user.interrupt`, because threads of a workflow run (an execution of an agent-written program that runs many agents) might still have calls waiting, and each needs an answer. An allowed custom tool call is cancelled differently, with a result whose `is_error` (Java, PHP: `isError`; C#, Go: `IsError`) is `true` and whose `content` text gives the reason. The denial in Python:

```python
client.beta.sessions.events.send(
    session_id,
    events=[
        {
            "type": "user.tool_confirmation",
            "tool_use_id": event.id,
            "result": "deny",
        },
    ],
)
```